The theme-factory skill, published by Anthropic in the GitHub repository anthropics/skills, comes with 10 pre-set color and font themes for slide decks and other artifacts. In the order the skill lists them, they are Ocean Depths, Sunset Boulevard, Forest Canopy, Modern Minimalist, Golden Hour, Arctic Frost, Desert Rose, Tech Innovation, Botanical Garden and Midnight Galaxy.